Curators at a museum assumed that their exhibit agent would freeze entirely while a request to publish new wall text awaited approval. One curator came back from lunch to find the request still pending, yet the agent had kept working on other parts of the exhibit.

This is expected in Claude Managed Agents (beta, header `managed-agents-2026-04-01`) when a session has async tools on. Async tools let the agent continue while its tool calls are open, and a call that waits on the client doesn't stop the agent's other work. An approval holds only that one call.

The publish call, whose `evaluated_permission` is `ask`, waits until the client sends a `user.tool_confirmation` event with the curator's decision. A developer who relies on an approval to hold back an action must not treat it as a pause on the whole session.